**I mostly care about sales calls. Which tools in the Salesloft integration for Claude deal with conversations, and do transcripts come into it?**

Four of the 14 tools on the Salesloft listing in the Claude marketplace have conversations in their names. One is a search tool, `search_conversations`. The other three end in `_by_id`: `conversation_by_id`, `conversation_recording_by_id` and `conversation_transcript_by_id`. Recordings and transcripts therefore each have a dedicated tool, separate from the one named for the conversation itself. Transcripts also appear in the listing's description, which says that answers are grounded in call transcripts along with real engagement data and deal activity.